Some Claude models on Microsoft Foundry come with a requirement that data be retained for 30 days, unless the customer qualifies for zero data retention with them. Your account team is the contact who can tell you whether you qualify. The models under this rule are called Covered Models, and Claude Opus 5.6 is one of them.